# Reply to a deployment proposal for an MCP tunnel

Hello Priya,

I read your plan for the Claude Enterprise MCP tunnel on Docker Compose. Four items need to change before I approve it.

**The company certificate authority (CA).** You suggested copying it into `data/` under the "Your own CA" option. Please don't. Whoever can read `data/` can read the CA key, and on Kubernetes the same holds for whoever can read the namespace's Secrets. The company CA stays out of the deployment.

**The fallback plan.** You proposed having our shared CA sign the proxy's certificate under "Your own server certificate". That option calls for a self-signed root CA dedicated to the tunnel. Someone who holds a connect token, the token that the tunnel client uses, and who can get that CA to issue a certificate for our tunnel domain can impersonate the proxy. Issue `tls.crt` and `tls.key` directly from the dedicated root. Name either `*.<your-tunnel-domain>` or each route's hostname, such as `docs.abc123.tunnel.anthropic.com`.

**The leftover setup token.** An Owner already created one for this tunnel. Its holder can add or revoke CAs until it is revoked or expires. Because both of your options use our own certificates, the token must be revoked and the tunnel's CAs checked before you begin the certificate steps.

**The routes.** One listed MCP server has no OAuth requirement, so remove it. Only servers that require OAuth, plus their authorization server when sign-in needs it, belong there. Also shrink `upstream.allowed_ips` in the proxy config to the tightest ranges covering the routed servers, which guards against server-side request forgery.

Tomas